**`hipaa` and `inference_hooks`: organization-level blocks**

`hipaa` and `inference_hooks` are values of `error.details.unsupported` for message threads, the beta Claude Messages API feature. The first means that the organization has HIPAA readiness enabled, and the second means that it has Inference hooks turned on. Threads don't support organizations with either setting. Because the cause is an organization setting and not a request feature, the way forward is to send the full conversation without `thread`.